Halfway through a long refactor in a Claude Code cloud session, Aisha is prompted to approve a test command that she had already allowed for the session. She changed nothing, and she wonders whether her approval was lost by mistake.

It can be deliberate. A cloud session may move to a new worker, and Claude Code 2.1.319 changed how session-scoped permission rules are handled at that move. When the session's deny and ask rules can't all be kept, the cloud session drops its session-scoped allow rules, so the user may be asked again.

The drop is conditional: it happens at a move to a new worker, and it is triggered when the deny and ask rules can't all be kept. Aisha can approve the test command at the new prompt and continue.